**A long scheduled run is close to its spending cap. Will raising the deployment's budget rescue it?**

It won't. In Claude Managed Agents (beta), a scheduled deployment copies its `budget` onto each session at the moment that session is fired. Editing the deployment's `budget` afterward affects only the next fired session and those that follow. A session that is already running keeps the cap it was created with.

To change the limit on the run in progress, update that session through its own session update. The `session_id` on the successful deployment run record identifies which session that is. If future runs need the higher cap too, update the deployment as well.